**Q: Isn't Claude Code just something you type into in a terminal or editor? I need help with work that happens outside my IDE.**

It reaches further than that. Claude Code has five main surfaces, namely Terminal, VS Code, JetBrains, Desktop and Web, and beyond those it integrates with three kinds of workflow: CI/CD, chat and browser. In CI/CD, GitHub Actions and GitLab CI/CD automate pull request reviews and issue triage. For chat, Claude Tag routes bug reports from Slack to pull requests on Team and Enterprise plans, and Channels pushes events from Telegram, Discord, iMessage or your own webhooks into a session. In the browser, the Chrome integration is the option for debugging live web applications.